**`skipWebFetchPreflight` for frequent rate limits**

`skipWebFetchPreflight: true` is a Claude Code setting that skips the WebFetch domain safety check. That check is the step in which the WebFetch tool sends a URL's hostname to `api.anthropic.com` and compares it with Anthropic's domain safety blocklist before requesting the page. The setting is an option when sessions on your network often get the message that the safety check is `rate-limited`, which comes from an HTTP `429` answer on a shared limit.